**I'd like my Managed Agents agent to search just the blog part of a site. Can the domain list include a path?**

For `web_search`, yes. Claude Managed Agents lets a `web_search` domain end in a path suffix, for example `example.com/blog`. That path may not include spaces, `?`, `#`, or any of `$ , | ^ !`. A `web_fetch` domain cannot have a path.

A `configs` entry in Python looks like this:

```python
{"name": "web_search", "allowed_domains": ["example.com/blog"]}
```

Plain hostnames are still the preferred choice for `web_search`. The search provider treats a path suffix as a URL pattern to match and not as a strict host rule, so list a hostname such as `example.com` where that meets your need.